A failed request to list an organization's Connectors (its remote MCP servers) can end in one of the Claude API's general HTTP errors or in an error particular to the endpoint. To recognize the particular kind, such as `too_many_connectors`, a client of `GET /v1/organizations/connectors` reads the response body and checks the value at `error.details.error_code`. The Connectors API is a beta limited to Claude Enterprise organizations; Claude Console organizations and organizations with HIPAA readiness enabled have no access to it.